**Sumsub integration for Claude: tool list**

The Sumsub integration for Claude, which connects Claude to a user's Sumsub account, lists 18 tools on its Claude marketplace page. In the order given there, they are:

```
how_to_sumsub
verification_level_list
verification_level_get
questionnaire_list
questionnaire_get
vasp_list
applicant_status_get
applicant_list
applicant_get
applicant_timeline_get
transaction_get
transaction_list
applicant_aml_case_get
applicant_fraud_network_list
applicant_create_individual
applicant_create_company
verification_link_create
feedback
```

The list starts with `how_to_sumsub` and ends with `feedback`.